A developer who wants to be asked before Claude Code edits a file, runs a test or executes a command is looking for Manual mode. Sessions in this permission mode begin read-only, and each prompt offers a one-time approval or a lasting allowance for the action. The exception is a built-in group of read-only commands: `git status`, `ls`, `cat` and others in that group run with no prompt.